# Design note: storing agent records returned by Create Agent

Our internal catalog keeps one record for each agent created through `POST /v1/agents` in the Claude API's Managed Agents beta. This note fixes how fields of the returned agent object map to that record, based on the sample 200 response.

**Top-level fields.** Besides its `id`, `type`, timestamps and `version`, the sample agent object contains `name`, `description`, `system`, `metadata`, `model`, `multiagent`, `tools`, `skills`, `mcp_servers` and `execution_identity`. The last of these is an object, shown as `{"type": "service_account"}`. The sample returns `multiagent` as null, so the column must accept null.

**Model.** Request and response need separate types. In the example request, effort is the string in `"effort": "high"`. In the sample response it is an object carrying a `type`, and the surrounding `model` object has four fields:

```json
"model": {
  "id": "claude-opus-5-5",
  "effort": {"type": "low"},
  "inference_geo": "inference_geo",
  "speed": "standard"
}
```

**Skills.** Every skill entry in the sample has a `skill_id`, a `type` and a `version` written as a string, so we store the version as text. Two types appear:

```json
{"skill_id": "xlsx", "type": "anthropic", "version": "1"}
{"skill_id": "skill_011CZkZFNu9hAbo3jZPRgTmx", "type": "custom", "version": "2"}
```

The agent's own `version` is a number, unlike these.

**MCP servers.** Model Context Protocol servers get a child table with columns for `name`, `type` and `url`, matching an entry such as `{"name": "example-mcp", "type": "url", "url": "https://example-server.modelcontextprotocol.io/sse"}`.